`drop_block_probe.py`, a script that replays captured Claude API requests against the preserved-thinking check, does not deduplicate dropped thinking blocks by `path`. The `path` in an `input_transformations` entry is a position in the request body, and positions shift whenever a harness truncates or compacts its history. Keying on it would count the same block again at its new index. The probe keys on the block itself, using `signature`, or `data` for a `redacted_thinking` block, and still keeps the path in its record.